Interceptors in the Claude Java SDK can now see the default API version on the request they receive. This comes from a change of order in the release for Claude API version `2026-10-21`. In v2 the backend supplied the version header only once interceptors had run; now the client adds the default `anthropic-version` header ahead of them.